**Five mistaken beliefs about dynamic workflow capacity, corrected**

These corrections concern dynamic workflows (beta) on self-hosted Claude Managed Agents. A dynamic workflow is a script, written by an agent, that starts many agents and combines their output. The server runs it in the background as a workflow run.

**"Workflow agents and other turns share one pool of 128."**
They are counted separately. While `scheduler.max_concurrent_turns` keeps its default, a server runs as many as 128 workflow agents at once and its 128 other turns besides. Plan for both kinds of work happening together.

**"128 is a fixed property of the server."**
The two figures of 128 are tied to the default value of `scheduler.max_concurrent_turns`. Check that setting before quoting them for a particular installation.

**"4 vCPUs and 8 GiB cover the whole installation."**
That recommendation is for each server, and it applies when runs often come close to 128 workflow agents at the same time. Two servers under such load get 4 vCPUs and 8 GiB apiece.

**"The Files API makes no difference to sizing."**
It raises the memory figure. A server sized for heavy workflow use takes one extra GiB when the Files API is in use, so 8 GiB becomes 9 GiB. The CPU recommendation remains 4 vCPUs.

**"A background run is invisible to the application until it finishes."**
Running in the background does not hide it. Workflow runs in Claude Managed Agents have states and emit events, and a client can follow those to track a run. Operators have a separate tool on the server: the `cma-server sched` command lists open runs with `runs` and ends them with `end-run`. A run ended that way can't be resumed.